The elapsed-time clock is a text marker that shows a Claude API agent how long it has been working. It gives the elapsed time in whole seconds in this format:

```
[elapsed 252s]
```

The marker is added before every request, the first one included, and it goes at the end of the newest `user` message. Anthropic measured the clock in this format on Claude Opus 5.5, paired with a sentence telling the agent that time matters.